# Questions from a Claude Code setup over SSH

**I installed Claude Code on a Linux server with npm 12, and `claude` says the native binary isn't installed. How do I stop this from recurring?**

npm 12 skips the postinstall step that places the binary unless your npm config allows it. Install with the native installer, then uninstall the npm package. Later updates bypass npm, so `Error: claude native binary not installed.` stays gone.

```bash
curl -fsSL https://claude.ai/install.sh | bash
```

**Login started, but I see no browser.**

Over SSH or another remote session, the browser may have opened on the wrong machine. Take the URL displayed in the terminal and open it in your local browser.

**The URL is broken across several lines and I can't click it.**

Press `c`. Claude Code copies the OAuth URL, which is the sign-in address, to the clipboard for pasting into a browser. This works for wrapped URLs in narrow or SSH terminals and whenever the browser fails to open automatically.

**I pasted the code and got `That doesn't look like the full code`.**

Go back to the browser, select the whole login code with the `#` in its middle, and paste it once more.

**Now it says `OAuth error: Invalid code. Please make sure the full code was copied`.**

The code has either expired or been cut short in copy-paste. Press Enter to try again, and complete the sign-in promptly after the browser opens.

**Login still fails and I can't tell why.**

Sign out completely with `/logout`, close Claude Code, restart it with `claude`, and authenticate again. This clean re-authentication resolves most cases where the cause isn't clear.